**When did Claude get smart reports, and who are they meant for?**

Anthropic announced smart reports for Claude on September 10, 2026, as a beta feature on Enterprise plans. The changelog entry filed them under IT and admins, and an admin is the person who sets up each report. A smart report shows the work getting done with Claude in an organization, what that work costs, and where sessions run into friction. The launch was a beta, and it came with a condition: the feature stays off until an Owner of the organization turns it on.